The result variant of a successful advisor tool call is named in `content.type` of the `advisor_tool_result` block, and the advisor model decides which one appears. The advisor tool is a Claude Messages API beta (header `advisor-tool-2026-03-01`) in which an executor model doing a task consults a higher-intelligence advisor model. `advisor_result` holds plaintext advice in `text` and comes from Claude Opus 4.8, Claude Opus 4.7, Claude Opus 4.6, Claude Sonnet 5 and Claude Sonnet 4.6. `advisor_redacted_result` holds encrypted advice in `encrypted_content` and comes from all other advisor models.